**Model switch rule: send the whole history**

A model switch happens when one Messages API conversation continues on a different model, for example moving to Claude Opus 5.6 or away from it. The rule for the client is to keep sending the complete history in either direction. Whenever the receiving model is unable to read a thinking block in that history, the API removes the block. Blocks removed this way are not billed, so leaving them in the request adds no charge for them.